A museum generates audio-tour scripts from laptops in its basement storage rooms, where the Wi-Fi is unreliable. Each script streams from Claude Haiku 4.5 through the Messages API, and whenever the text stops halfway, a curator clicks "start over" and waits for the whole script again.

That restart is avoidable. On Claude 4.5 models and earlier, a stream cut short by a network issue, a timeout or another error can be resumed from where it stopped, so the entire response isn't processed a second time. The app saves what arrived, sends a new request with that text opening an assistant message, and streams the remainder.

Resumption works from the most recent text block, because tool use and thinking blocks cannot be partially recovered. A stream that uses structured outputs or strict tools should be discarded and sent again. Claude 4.6 and later models put the partial text in a user message instead.